**Q: My calendar has dates but no times. I've heard the social-content-engine skill in Anthropic's Small Business plugin falls back to midday. Is that so?**

That's correct. When staging a post in HubSpot, the social-content-engine skill tells Claude to use noon local time in the owner's timezone unless the owner specifies otherwise. The time goes in the post's `scheduledAt` field, which takes an ISO 8601 value that includes a timezone offset. One more condition applies: `scheduledAt` must be in the future relative to the time of the API call. If you want a post to go out at some other hour, state it, and your time replaces the noon default.